Once a Model Context Protocol (MCP) client knows a resource's URI, say `file:///project/src/main.rs`, it can ask the server for the actual contents by passing that value as the `uri` parameter:

```json
{"jsonrpc": "2.0", "id": 2, "method": "resources/read", "params": {"uri": "file:///project/src/main.rs"}}
```

Version 2026-07-28 also demands the required `_meta` request metadata fields, which are left out above. Caching is supported for this retrieval, and the method name for it is `resources/read`.